A banker selling a medical-waste hauler notices that the largest rival in the business closed a similar acquisition not long ago. He is unsure whether this makes the rival a strong candidate or a poor one.

Two notes in the buyer-list skill, part of the Investment Banking plugin in Anthropic's anthropics/financial-services repository, apply to this rival. The skill advises researching recent M&A (mergers and acquisitions) activity because buyers who just did a deal in the space are "either hungry for more or tapped out". The recent deal could therefore point either way, and the banker has to find out which. Since the rival is also a direct competitor, a company in the same space that would gain market share, the skill advises checking for antitrust concerns and flagging any such buyer that might face regulatory issues.